**`statusMessage` on an MCP task**

`statusMessage` is optional text, such as `Compiling, 40 of 212 files done`, that a Model Context Protocol (MCP) server attaches to a long-running task. Claude Code's `/tasks` view shows the value from the server's latest `tasks/get` response. It doesn't show the value from the first answer to `tools/call`. A `tasks/get` response that omits the field clears the text. Claude Code can also display one of its own status messages, such as `reconnecting…`, in place of the server's.